# Reply to a product manager: can our agent read customer drawings on self-hosted Claude Managed Agents?

You asked whether an agent on a self-hosted Claude Managed Agents server could look at the drawings and spec sheets that customers send, and what we would need first.

The feature that fits is the Files API. It suits three needs: having an agent read images or documents, having it work on files in its sandbox and return the results, and reusing one file without uploading it again. The third matters for us, because a spec sheet is uploaded once and then shown to the agent by its ID in any message, across sessions.

Access comes first. Self-hosted Claude Managed Agents is requested through our Anthropic account team. If we already belong to a Claude Console organization that has access, we sign in to the Claude Console and switch to that organization.

Next is storage. On a self-hosted server the Files API is in preview, and it stays off until we provide a file store, the place where file contents are kept. The store can be a bucket. A directory is also possible for servers that run on one host.

Your second idea, where the agent edits files and hands back a marked-up version, relies on the server copying files in and out of the sandbox. How we get that depends on how we run sandboxes:

| Sandboxes run on | Copying |
|---|---|
| Docker Compose | Starts when the Files API is turned on |
| Kubernetes | Must be turned on as well as the Files API |
| Workers we start ourselves | Needs another way to move data in and out |